Elena leads a marketing team and returns from two days off to find a finished campaign summary in her Slack channel. She wants to see how it was put together without chasing the colleague who requested it.

The summary came from Claude Tag, Claude working in Slack channels, and Claude Tag works in the open. Its plan, its progress and its result are in the Slack thread, visible to anyone in the channel, so Elena only has to read the thread.

One exception applies. If the task used a member's personal connectors, meaning that person's own connections to their tools rather than Claude Tag's service accounts, the thread has the result Claude posted, while the detailed work lives in a session only that member can open. In that case Elena has to ask her colleague about the steps.